**Q: My company keeps all its S3 buckets in a central storage account. As an Enterprise Frontier Safeguards platform on Amazon Bedrock, we'll hold the buckets for our customers. Putting them in that account is fine, right?**

Avoid that, unless the storage account is also the one calling Bedrock. When you, the platform serving Claude to end customers, hold the Enterprise Frontier Safeguards (EFS) bucket, put it in the AWS account that makes the requests. With a bucket in any other account, your transcripts can leave out your system prompt and tool definitions.

That gap matters because the holder of the bucket and key is also the party who reviews Safety Cases. Your reviewers could be reading conversations without the instructions and tools that you gave the model.